**Q: Can my code count on the main agent replying immediately whenever a Claude Managed Agents workflow run ends?**

Don't depend on it in every case. The normal pattern in Claude Managed Agents (beta) is that when a workflow run (the background execution of a multi-agent program the agent wrote) ends, the agent that the session runs gets a turn to read what the run did. From there it can answer you, or it can start another run, so even that turn may not produce a final reply. There are also cases where the turn comes later or doesn't come at all, and your client should allow for both.